**Totals from a large sales export without paying for every row**

To find the best-selling region in a huge export, Claude does not need every row as input tokens; it needs the computed result. Keeping the rows out of the prompt and letting the model run the calculation in a sandbox achieves that. On the Claude API the parts are the Files API, which supplies the file to mount, and code execution, which does the work. Leave this pattern aside if no extraction or computation is involved: the extra trip inflates tokens, and sandbox container hours beyond the free allowance are billed.